Before the next budget meeting, a finance analyst has to find out how much more work a software company got done after handing its employees an AI assistant. One reported result comes from GitLab, the DevSecOps (development, security and operations) platform company. According to Anthropic's GitLab case study, GitLab saw productivity gains of 25–50% across teams after incorporating Claude into key workflows.

The analyst should carry the figure into her notes as a range, because that is how the case study gives it, with 25% at the low end and 50% at the high end. She should also record when it was seen: during GitLab's initial pilot program with Claude for Work, the Claude Enterprise plan. The range describes what GitLab's teams experienced in that pilot.